**What starts the Java MCP weather server**

Execution of the Spring AI Java weather server for the Model Context Protocol (MCP) begins in a Spring Boot application class, separate from the `WeatherService` class where the tools are written. Its `main` method passes the class and the command-line arguments to `SpringApplication.run`:

```java
@SpringBootApplication
public class McpServerApplication {

    public static void main(String[] args) {
        SpringApplication.run(McpServerApplication.class, args);
    }
}
```

The class carries the `@SpringBootApplication` annotation and is named `McpServerApplication`.